A photographer's studio has an agent that renames and resizes images from one uploads folder. For convenience, the developer mounted the whole file server into the container and launched the process under an administrator account.

This gives the agent's tools far more reach than the job needs. In a self-hosted sandbox for Claude Managed Agents (beta), tools run with whatever permissions your process has. The blast radius, meaning how much one tool execution could affect, currently spans the entire file server.

Two changes shrink it. First, apply least privilege to the process user, granting that account only what resizing and renaming require. Second, mount just the directories the tools need, here the uploads folder and an output folder. Anthropic can't isolate tool executions from each other inside the sandbox, so these limits come from the developer's own configuration.